Developers building an AI security server for a Claude Enterprise organization will never see a system prompt or a tool definition in the requests Anthropic sends them. Nor can they count on inspecting material the user supplies somewhere other than a message, including project documents, project instructions, selected code or saved preferences. What is governed is the set of inference requests that drive a user's conversation or session. That scope defines Inference hooks, which obtain the server's verdict before the model runs.